A vice president at an investment firm has a board meeting next week and a lending agreement whose conditions one of his companies must keep meeting. He wonders what to type to get Claude working on these jobs.

The portfolio-monitoring skill in Anthropic's anthropics/financial-services repository is meant for three uses: reviewing portfolio company financials, preparing board materials and monitoring covenant compliance. His board pack and his loan conditions fall under the second and third.

The skill's description lists the phrases it triggers on: "review portfolio company", "monthly financials", "how is [company] performing", "covenant check" and "portfolio update". For the loan conditions he can ask for a "covenant check". For the board meeting he can ask for a "portfolio update", or put the company's name into "how is [company] performing".